**Two cookbook agents that should escalate: receipts and fraud review compared**

Among the notebooks for Claude Managed Agents (Anthropic's hosted runtime for stateful, tool-using agents) in the claude-cookbooks repository, two use sample data containing cases that the agent should escalate instead of settling itself. Both datasets live in `managed_agents/example_data/`, where every fixture, or sample input, includes at least one deliberate trap so that the agent cannot count on succeeding at the first try. A receipt right on the edge of an approval threshold is one such trap.

| | Receipts | Fraud review |
|---|---|---|
| Notebook | `CMA_gate_human_in_the_loop.py` | `CMA_with_mongodb_atlas.ipynb` |
| Directory | `gate/` | `mongodb_on_cma/` |
| Focus | Human-in-the-loop approval lanes with custom tools | Grounding a fraud-review agent in MongoDB Atlas retrieval |
| Data | `policy.yaml` and twelve receipts | `seed_transactions.jsonl`, 20 transactions |
| Approximate runtime | 3 minutes | 4 minutes |

The receipts are organized around written rules. `policy.yaml` describes the approval rules, and the twelve receipts between them exercise every branch of that policy. Some are clean approves, some are clean rejects, and a couple are ambiguous enough that the agent should escalate them rather than guess.

The transactions are organized around retrieval. Each line of the file holds one transaction with a precomputed 1024-dimension embedding. They are sorted into five lanes: clean approve, clear reject, structuring, high value and fraud ring. That spread ensures that hybrid retrieval and the graph traversal, two of the notebook's retrieval patterns, each have something genuine to surface. Borderline transactions are mixed in as well, and for those the intended outcome is escalation rather than an automatic decision.